A new part-time agent at a pet supplies store opens a long chat thread on his first shift. He doesn't yet know the store's answers to common questions, and he wants a response that fits what was already said.

The chatway-ai-reply-assistant skill, part of the Shopify Customer Support by Chatway plugin in the Claude marketplace, is described for this job. According to its listing, it drafts and sends accurate customer replies using two inputs: the conversation history and the user's Chatway knowledge base. The history supplies the earlier exchange, and the knowledge base holds the store's own material. The skill is meant to be used when someone asks to answer live chat conversations or support tickets, or to prepare reply drafts, so the agent can ask for a draft first.